**I'm moving to Claude Managed Agents. Do I add the advisor to the agent's tool list like I did in the Messages API?**

No. Claude Managed Agents sessions do support an advisor, a second model that the agent can consult, but it is not set up as a tool definition. You configure it as the `advisor` member of the agent's `multiagent` block, with `type` set to `"enabled"` and a `model` naming the advisor:

```
"multiagent": {
  "advisor": {"type": "enabled", "model": ...}
}
```

Replace `...` with the advisor's model ID. The entry you had in `tools` for `client.beta.messages.create(...)` belongs to the Messages API's beta advisor tool, and in Managed Agents the `multiagent` setting takes its place.